Restoring files after a run has finished in the Python Claude Agent SDK takes two saved values. Both are collected while iterating `client.receive_response()` in the original run, which needs checkpointing and the `replay-user-messages` extra argument enabled:

```python
if isinstance(message, UserMessage) and message.uuid and not checkpoint_id:
    checkpoint_id = message.uuid
if isinstance(message, ResultMessage) and not session_id:
    session_id = message.session_id
```

Later, a new client resumes that session with checkpointing on, sends an empty prompt to open the connection, and leaves the loop right after calling `rewind_files()`:

```python
async with ClaudeSDKClient(
    ClaudeAgentOptions(enable_file_checkpointing=True, resume=session_id)
) as client:
    await client.query("")
    async for message in client.receive_response():
        await client.rewind_files(checkpoint_id)
        break
```